**Q: I'm new to agents. If mine works through a ticket queue with automatic summarization on, does the SDK wait until a ticket is finished before it clears the history?**

It doesn't wait. SDK-based compaction, set with `compaction_control` on the beta `client.beta.messages.tool_runner` in the Anthropic Python SDK (0.74.1 or later), replaces the history with a summary when token usage exceeds `context_token_threshold`. The trigger is the token count, not a task boundary, so it can land partway through a unit of work.

Both compactions did exactly that in the Claude Cookbook tutorial "Automatic context compaction" (November 24, 2025), where each ticket had seven steps: fetch, classify, research, prioritize, route, draft and complete. The first came after 2 of 7 steps of TICKET-3, and the second after 3 of 7 steps of TICKET-5.

Anyone on Opus 4.6 is advised to use server-side compaction.